A law professor teaching a seminar on technology fears that AI tools invent cases and statutes, and she wants an example of how a real product tries to prevent made-up answers.

Law&Company's SuperLawyer, described in Anthropic's case study, is one. Because legal work involves citizens' fundamental rights, minimizing hallucination, where a model states false information as fact, was crucial to Law&Company. The company implemented a Retrieval Augmented Generation (RAG) system, which lets Claude reference relevant legal data before it responds. Claude's function-calling capabilities then help organize information in the sequence that each user request needs. For her seminar, the design has two parts to discuss: retrieval supplies the legal material behind an answer, and function calling arranges that material for the particular request.